**Two tokens in one pod**

An EKS pod that talks to both AWS and the Claude API carries a token for each. The one that IAM roles for service accounts (IRSA) injects is addressed to `sts.amazonaws.com`, while a Workload Identity Federation rule for EKS expects Anthropic as the audience. Presenting the IRSA token produces an `aud` mismatch, which leads the list of EKS-side reasons for a rejected exchange. The remedy is a second `serviceAccountToken` projection declared with `audience: https://api.anthropic.com`.